**Remove Federation Rule Workspace is idempotent**

Remove Federation Rule Workspace, the beta Claude API endpoint that disables a workload identity federation rule for a workspace, is idempotent. An enablement is the state of a rule being enabled for a given workspace. If that enablement was already removed, a call to `DELETE /v1/organizations/federation_rules/{federation_rule_id}/workspaces/{workspace_id}` still succeeds. Sending the same request twice therefore does not fail just because the first one already did the work.